Two edits turn Anthropic's sample for the Claude sign-in button into its sample for the Linked billing button: the link target and the label. The class and the SVG logo stay as they are. Both samples, from the Claude Platform OAuth beta, appear here with the logo abbreviated, sign-in first and Linked billing second:

```html
<a class="claude-button" href="/auth/claude"><svg ...>...</svg> Sign in with Claude</a>
<a class="claude-button" href="/claude/billing/link"><svg ...>...</svg> Link your Claude organization</a>
```